**One plugin out of sixty shows `scan_unavailable` and the others have normal results. I was told that value is always safe to skip. Is it?**

Not in this pattern. For a security job on the Claude Enterprise Plugins API, the treatment depends on how widely the value appears. Flag a plugin that reads `scan_unavailable` while others do not, which is your case, and also flag one that reads that way in several consecutive runs.

Skipping is right when every scanned plugin in a response reads `scan_unavailable`, since results might then be unavailable. For that run, leave out the tests on `content_scan` for those plugins. Don't count the result as a change in the scan either, so it does not by itself trigger another download of versions that were already reviewed.